**Q: We run an MCP server with push events. When a client's stream goes away, do the per-subscription polling loops keep running in the background?**

They stop. Push delivery in the MCP Events Extension runs over `events/stream`, a long-lived request that delivers events as notifications. The non-normative SDK guidance in SEP-3415 (created 2026-10-05) scopes push state to the lifetime of that request. Once it closes, all loops and listeners stop.

The loops in question come from poll-driven push, the default pattern, where the SDK keeps an internal polling loop per push subscription and periodically calls the server's check function. Webhook mode has a different lifetime: the SDK holds each webhook subscription under its own TTL, which the client refreshes.